A custom skill in Claude Cowork saves a finished task so that it runs with the user's standards from then on. For regulatory briefs, the user first tells Claude their own rules, such as jurisdictions and memo format, and then sends a prompt like "Make what we've done in this task so far into a skill called /applicability-brief." The user reviews the skill and saves it if Claude hasn't already. It can be shared with teammates.